Finding the cause of a prompt cache miss on Claude Platform means separating two possibilities: the application altered its request, or the request stayed the same and the cache still was not read. One signal cannot settle that. The `diagnostics` field from cache diagnostics covers whether the Messages API request changed, and `usage.cache_read_input_tokens` covers whether the cache hit. The combination has meaning only when the turn passed an actual earlier response `id`, not `null`, as `previous_message_id`.